"Packaging a Skill" is Step 5 of the skill creation process in the skill-creator guide. That guide is kept as `references/skill-creator-original.md` in the skill-development skill of the plugin-dev plugin, in the GitHub repository anthropics/claude-plugins-official. A skill is a modular, self-contained package that extends Claude's capabilities, made of a required SKILL.md file and optional bundled resources. According to the guide, once the skill is ready it should be packaged into a distributable zip file, and that zip file gets shared with the user.